A conversation can switch to a less capable Claude model even when the message that the person typed isn't the cause. The trigger may sit in a file, a web search result, content from a connector or memory, because all of the material that the model reads gets checked along with the newest message. These automated safety checks are called classifiers, and each request sent to Claude Opus 5.6, Opus 5.5 or Opus 5 passes through them.